**Q: I'm new to the Claude API and only need one word back. Is a big `max_tokens` a waste of money there?**

No. You pay for the tokens Claude generates, and the cap itself costs nothing, so unused room is free. A tiny cap is the risky choice. Many Claude models think by default, meaning they generate reasoning before the visible answer, and that thinking counts toward `max_tokens`. If the thinking uses up the allowance, the response can end before any text appears, and your one word never arrives. Leave space for thinking even on the shortest tasks. To shrink the token count, try a lower effort level, which usually generates fewer tokens.